`ZoomVideoSDKInitParams` carries the settings passed to `sdk->initialize` when a Windows app starts the Zoom Video SDK. The Zoom plugin's Windows Video SDK guide fills two of its fields, setting `domain` to `L"https://zoom.us"` and `videoRawDataMemoryMode` to the heap mode:

```cpp
ZoomVideoSDKInitParams initParams;
initParams.domain = L"https://zoom.us";
initParams.videoRawDataMemoryMode = ZoomVideoSDKRawDataMemoryModeHeap;
sdk->initialize(initParams);
```

The `sdk` variable is the root `IZoomVideoSDK` object.